# Design note: organization-level controls for a Claude Code rollout

An organization that deploys Claude Code to many machines has its own settings layer, called managed settings, which sits alongside each developer's user file (`~/.claude/settings.json`) and a repository's project and local files (`.claude/settings.json` and `.claude/settings.local.json`). This note covers four controls an administrator can plan around.

**Computed policy.** When managed settings need to be computed, `policyHelper` runs an executable that produces them at startup. Three sub-keys shape it: `policyHelper.path` names the executable, `policyHelper.timeoutMs` sets how long Claude Code waits for it, and `policyHelper.refreshIntervalMs` re-runs it in the background on an interval. The parent key and all three sub-keys are managed-only.

**A version window.** Two managed-only keys bound the versions that may run. With `requiredMinimumVersion`, Claude Code refuses to start on a version older than the organization requires. With `requiredMaximumVersion`, it refuses to start on a version newer than the organization allows.

**Plugins and mods.** Administrators can add their own wording to the plugin trust warning through `pluginTrustMessage`, which belongs in managed settings only. The related `prependPlugins` key runs the organization's mods before every mod a user installs, and it has a slightly wider scope: user or managed settings.

**Background processes.** On macOS and Linux, `processWrapper` sends Claude Code's background processes through a corporate launcher. Like `prependPlugins`, it can be placed in user or managed settings, so a repository's project or local file is not a place for it.

Of these keys, only `prependPlugins` and `processWrapper` can also be set by an individual developer in `~/.claude/settings.json`. The rest must come from what the organization deploys.